**A conversation about two kinds of feed entries**

Priya had just joined a team whose Claude API organization uses Access Transparency, the feature that logs Anthropic personnel's access to customer content on the Compliance API Activity Feed. The organization also uses a customer-managed encryption key (CMEK).

"I found an `anthropic_access` entry with `reason_code` set to `incident_response`," she said. "What does that tell me?"

"Someone at Anthropic viewed the content while investigating an incident that affected our organization," Tomas replied. "The other viewing code is `safety_review`, for a usage-policy or safety investigation."

"How many other codes should I expect?"

"Two more, `policy_violation_investigation` and `csae_report`. The four form a closed set, and Anthropic will update its Access Transparency documentation if it adds one. Those last two describe preservation."

"Which is what?"

"In rare cases Anthropic holds specific content beyond the standard retention window, for instance when a safety review confirms severely harmful content that an ongoing investigation requires. Each time, a `cmek_preserve` event goes to our feed. Your filter on `anthropic_access` won't return those, so change the type." He typed:

```bash
curl --fail-with-body -sS -G \
  "https://api.anthropic.com/v1/compliance/activities" \
  --data-urlencode "activity_types[]=cmek_preserve" \
  --data-urlencode "limit=50" \
  -H "x-api-key: $ANTHROPIC_COMPLIANCE_ACCESS_KEY" \
  -H "anthropic-version: 2026-10-21"
```

"And our key still encrypts whatever this lists?"

"No. For a CMEK organization, preserved content is re-encrypted outside our key so the investigation can proceed independently of it. The event is our record of that movement. All the other retained content remains under our key."